A Simulator build and a build on a real iPhone or Mac authenticate to the Claude API differently. In the Simulator, the developer uses an API key, because the keyless method can't run there. That method, App Attest, needs a physical device, and it is also impossible on hardware without a Secure Enclave. Trying out App Attest therefore means running the app on a physical device that has one, using the Claude for Foundation Models Swift package, a beta that depends on the OS 27 betas.